"Which request field says where our stored data lives?" asks a developer building a genealogy app that sends scanned family letters to Claude. She has searched her Messages API code and found nothing.

No request field does this. The setting is workspace geo, which covers data at rest and endpoint processing such as image transcoding, and it is configured on the workspace. To set it, she creates a new workspace in the Claude Console:

1. Open Workspaces at `platform.claude.com/settings/workspaces`.
2. Click **Create workspace**, which leads to `platform.claude.com/settings/workspaces/new`.
3. Type a name for the workspace.
4. Check the value shown in the **Workspace geo** field.
5. Click **Create workspace** to finish.

Step 4 is the only chance to review the value, since workspace geo can't be altered after creation. Currently the only available value is `"us"`.